To detect when its Claude Managed Agents agent has finished, a podcast studio's show-notes tool searches the replies for the word "done." The check misfires whenever a guest quote contains that word. Claude Managed Agents (beta) sends an explicit signal for this: the agent emits a `session.status_idle` event when it has nothing more to do. Going idle is the final stage of handling a user event. Before it, the platform provisions the sandbox, runs the agent loop, runs the tools and streams events. The studio's Python SDK code, where `session` is the running agent instance, can exit on the event type and ignore the wording:

```python
with client.beta.sessions.events.stream(session.id) as stream:
    client.beta.sessions.events.send(
        session.id,
        events=[
            {
                "type": "user.message",
                "content": [
                    {"type": "text", "text": "Write show notes for episode 42 to notes.txt"},
                ],
            },
        ],
    )
    for event in stream:
        if event.type == "session.status_idle":
            print("Show notes ready.")
            break
```